The publisher of a small literary quarterly needs a set of slides for sponsors and a web page for the spring issue. Her developer wonders whether Claude Opus 4.8 has to be given separate design instructions for each, or any at all.

Claude Opus 4.8 carries one default house style into both slide decks and web UIs: cream or off-white backgrounds, serif display type, italic word-accents and a terracotta or amber accent. This style reads well for editorial briefs, which is what a literary quarterly is, and it suits hospitality and portfolio work too. The developer can therefore start from the default for both pieces and judge the output. The same style fits poorly on dashboards, dev tools, fintech, healthcare or enterprise apps, so a subscriber-analytics dashboard for the quarterly would need its own explicit design direction.